Choosing how a client authenticates at `https://auth.claude.com/v1/oauth/token`, the token endpoint for signing in with Claude (a Beta Service), means consulting two lists. For the signing algorithm, the options are `ML-DSA-44`, `ML-DSA-65`, `ML-DSA-87`, `ES256`, `ES384`, `ES512`, `RS256`, `RS384`, `RS512`, `PS256`, `PS384` and `PS512`, published as `token_endpoint_auth_signing_alg_values_supported`. For the method, the options are `none`, `client_secret_post` and `private_key_jwt`. The discovery document publishes those three as `token_endpoint_auth_methods_supported`.